Support tickets reach Aiko about her terminal agent failing against a recently released database server. The logs show that the server rejects the version her agent asks for, after which her catch-all error handler switches to the old handshake.

The handler is treating a modern server as a legacy one. In the Model Context Protocol (MCP) stdio transport, specification 2026-07-28, a client probes with `server/discover`. If the reply is a recognized modern JSON-RPC error such as `UnsupportedProtocolVersionError`, the server is modern (it uses per-request metadata) and simply does not support the requested version. The client uses one of the versions in the server's advertised `supported` list and does not fall back to `initialize`. Aiko's fix is to check for recognized modern errors first and choose a version from `supported`. Only other errors, or a timeout, lead to the legacy handshake.